The `intent.md` play in Anthropic's AI-native SDLC playbook runs in five steps:

1. The originator describes the problem to Claude in their own words, with no formal language required.
2. They brainstorm until the idea is concrete, while Claude asks what an analyst would ask about scope, users, constraints and what success looks like.
3. They ask Claude to write the result as `intent.md`, a markdown proto-spec, using the organization's template.
4. The originator corrects anything Claude misunderstood.
5. The file is committed to the shared home, and the product owner picks it up there.